Where a company draws the line between a launch blocker and a mere heads-up is learned, in Anthropic's product-legal plugin, from concrete cases. During setup Claude asks product counsel to recall a launch they blocked, a scary-looking issue they answered with "ship it," and the recurring product-manager question that almost never turns out to be a problem. The `cold-start-interview` skill in the claude-for-legal repository groups these under "P0 vs. FYI" and labels it the key question of Part 2.